Access policies at an aquarium-supply retailer are configured in a separate vendor's console, and they have been live for months. The developer who reports on the company's Claude security results sees the matching item marked neither passed nor failed, and adds a retry loop in case detection is slow.

Retrying won't change anything. In Security posture (claude.ai Organization settings), `oauth_conditional_access` is a manual control: Anthropic cannot read the setting, which happens for instance when it lives in another vendor's console, so a person decides the result. Until an attestation is in effect, the Compliance API reports `not_attested`. Someone who is allowed to attest records a statement on the Security posture page, choosing Completed if the control is in place, and the result becomes `passed`. If that attestation is cleared or reaches its end date, the control returns to `not_attested`.